The router classification is what Auto, the model router in unified Claude, produces for a chat when picking its model. Auto is in beta for Enterprise plan organizations. The classification is saved with the chat and also in Anthropic's usage records. If the chat is deleted, the classification stays in those usage records.